When the toolbar in Zoom's full-page Client View is cropped off screen, shrinking the interface with `transform: scale(0.95)` and `transform-origin: top center` is the suggested remedy. The element is also given `position: fixed`, a width of `100vw` and a height of `100vh`, every rule marked `!important`. Adding `z-index: 9999` keeps Zoom's UI from sitting behind the app shell or overlays, which is described as critical for single-page apps such as React or Next. These styles target `#zmmtg-root` and come from the `build-zoom-meeting-sdk-app` skill in the Zoom plugin of Anthropic's knowledge-work-plugins repository.